**Decision Guide: Locating a Stalled Startup in a Zoom Windows Meeting SDK App**

The Zoom plugin's authentication guide for the Windows Meeting SDK, in anthropics/knowledge-work-plugins, lists three best practices for JWT (JSON Web Token) authentication: validating the token up front, waiting with a timeout and progress updates, and cleaning up the SDK on failure as well as success. An app that follows them and logs meeting statuses produces messages that show where startup stopped.

**If `ValidateJWT(const std::wstring& jwt_token)` returns false,** the token's format is the problem, and the printed message names the failed test:

- "JWT token too short" means the length is under 100 characters.
- "JWT token doesn't start with 'eyJ'" means the prefix is wrong.
- "JWT token should have 2 dots" means the string is not split into exactly three parts.

**If the wait for authentication times out,** clean up the SDK before exiting, as on any failure.

**If authentication succeeded but the app is not in the meeting,** look at the last status passed to `onMeetingStatusChanged(MeetingStatus status, int iResult)`. The guide's listener logs seven values:

- `MEETING_STATUS_IDLE` prints "Idle".
- `MEETING_STATUS_CONNECTING` prints "Connecting...".
- `MEETING_STATUS_WAITINGFORHOST` prints "Waiting for host...".
- `MEETING_STATUS_INMEETING` announces that controllers are available.
- `MEETING_STATUS_DISCONNECTING` prints "Disconnecting...".
- `MEETING_STATUS_ENDED` prints "Ended".
- `MEETING_STATUS_FAILED` prints the error code carried in `iResult`:

```cpp
case MEETING_STATUS_FAILED:
    std::cerr << "[MEETING] FAILED - Error: " << iResult << std::endl;
    break;
```